**Q: Where do I find conversation titles in Claude Desktop on 3P telemetry? I want to match them to session IDs.**

Look on the `claude-desktop` stream, which holds the desktop application's own events, for `desktop_session_title_set`. In Claude Desktop on third-party (3P), that event carries the title of each task and Code session, plus the Claude Code `session.id` that you join on.

Two settings decide what you receive. The event is exported only when `otlpDesktopLogLevel` is `info` or `debug`. The title text itself is included only when `otlpContentCapture` contains `userPrompts`. If the event never appears, check the log level; if it appears without a title, check the capture categories.